**Q: My customer on Google Cloud gave me their project ID. Isn't the project number redundant at that point?**

You need both. For a customer-held Google Cloud Storage bucket with Enterprise Frontier Safeguards (EFS) on Claude Platform, the customer supplies a new bucket name, its region, their Google Cloud project number and their project ID. Go back and ask for the project number, along with the bucket name and region if you don't have them yet. If the customer hasn't settled on a region, send them the supported Cloud Storage regions and the organization policies to check first, since they should have both before choosing.